**Connected to Google, but the style guide is missing**

A managing editor at a trade magazine created a fresh account, `claude@yourcompany.example.com`, and used it to connect Google Drive to Claude Tag with Google sign-in. The consent screen went through. When a writer asks Claude in the channel about the house style guide, the document isn't within reach, although the editor can open it herself.

The connector's reach is whatever the signed-in Google account can see. The editor's own access plays no part, and a dedicated account starts with nothing shared.

The fix happens in Google. She shares the editorial folder with the dedicated account, and would do the same with any calendar that Claude needs through a Google Calendar connector. This sharing should be done before testing the connector.